The inventory agent at a bicycle-parts wholesaler took weeks to get right: it connects to the stock system through an MCP server and carries its own skills. Now a new ordering agent needs its help, and the developer has begun pasting the inventory prompt into the ordering agent.

Copying is unnecessary with Claude Managed Agents, currently in beta. An agent that already exists can be named in another agent's `multiagent` block, which makes it a predefined agent. It keeps its own model, system prompt, tools, MCP servers, and skills when called.

Placement decides how it is reached. `subagents.predefined_agents` lets the ordering agent delegate to it, and `workflows.predefined_agents` lets a workflow (a background program that runs many agents) use it:

```json
{
  "multiagent": {
    "type": "multiagent_20261001",
    "subagents": {
      "type": "enabled",
      "predefined_agents": ["agent_01J8XkN5uT3vHpLqRfWdY2"]
    }
  }
}
```

The `multiagent_20261001` type is unavailable on Amazon Bedrock.